`.github/workflows/publish.yml` is the GitHub Actions workflow that publishes the Claude Agent SDK for Python package to PyPI, the Python Package Index. To create a new release, a maintainer of the anthropics/claude-agent-sdk-python repository triggers this workflow manually from the Actions tab on GitHub.